Two separate questions decide how a Kubernetes cluster fetches the Claude Managed Agents dispatcher and sandbox images. If they come from a mirror or your own build, the `cma-sandboxes` chart needs the registry holding both in `image.registry`, plus `image.tag` whenever the tag is not the release's version. If you want exact images rather than the version tag, which is the default, copy both digests from the release's notes into `image.dispatcherDigest` and `image.sandboxDigest`. One digest without the other is refused.